Packing an entire archive of long articles into one bulk submission can push the total request size past 256 MB. Splitting the archive across several smaller batches, each under that size, avoids the problem and leaves the job more manageable. A developer who sends the oversized version to the Message Batches API might receive HTTP status 413 with the error `request_too_large`.